Model choice, effort level, and thread count all affect usage in a Claude Code project, where Claude runs tasks as parallel sessions called threads. For work that doesn't need the largest model, choose a smaller model or a lower effort level for threads. In the project conversation, you can also ask Claude to run fewer threads at a time, or to answer small questions itself rather than start a thread. Projects are in public beta on Pro, Max, Ultra, Team, and Enterprise plans.